How does an application learn that Claude is waiting for it to run a function? For client tools, which execute in the developer's application rather than on Anthropic's infrastructure, the Claude Messages API response describes each requested call in a `tool_use` block, and there can be more than one. The application's job is to run the operation and reply with a `tool_result`. The response marks this handoff with `stop_reason: "tool_use"`.